Speed-to-lead, a skill in Anthropic's Small Business plugin, has Claude write lead replies plainly as the business owner. It rules out an automation disclaimer, saying that a line like "This is an automated response" undoes the whole benefit. It also rules out invented familiarity: a reply may reference only what the prospect actually wrote. The skill notes that "I saw you're doing great work" is a tell when nobody looked.